**Git worktrees are impractical in our repo. Can I make background sessions edit the normal checkout instead?**

Yes. By default, Claude Code moves a session started with `claude --bg` or dispatched from agent view into a git worktree under `.claude/worktrees/` before it edits files. To turn that off for a repository, set `worktree.bgIsolation` to `"none"` in the project's `.claude/settings.json`:

```json
{
  "worktree": {
    "bgIsolation": "none"
  }
}
```

With this setting, background sessions edit your working copy directly and don't move into a worktree first. Keep in mind that the worktree is what gives each parallel session its own place to write, so with isolation off they all change the same working copy.